A developer building a bedtime-story app in Python notices that children stare at a blank screen until the whole story is finished. She wants the words to appear as they are written.

Streaming in the Claude API Python SDK fits this need. The basic pattern opens `client.messages.stream()` as a context manager, using a `with` block, and loops over `stream.text_stream`, which yields the response text in pieces as it arrives.

```python
with client.messages.stream(
    model="claude-opus-5-6",
    max_tokens=64000,
    messages=[{"role": "user", "content": "Write a story"}]
) as stream:
    for text in stream.text_stream:
        print(text, end="", flush=True)
```

Here `end=""` keeps the pieces joined without added line breaks, and `flush=True` pushes each piece to the output right away. In her app, she replaces the `print` call with code that appends each piece to the story page.